A quality manager is asked whether the daily one-pager can be trusted in the leadership meeting. She wants to know what is verified before the file is saved.

The short Operations page from the morning-plant-pulse skill in the Claude for Manufacturing plugin runs these checks before writing anything:

- no new numbers: each printed number is a figures row, and the page carries the row id
- no draft wording
- the assumed zone is named when there is no plant profile
- the safety label, the lockout trigger and the four-sentence cap on the machine decision
- the decision order
- the Month view on the last day equals the full page's month
- the Provisional label is in every view that a normalization touched

Any failure means that no page is written. To trace a printed number, she uses its row id to find it in the figures.